"Needs you" is the first of three email buckets in the triage rules of the inbox-manager skill, part of Anthropic's Small Business plugin. An email belongs there only if the business owner personally has to do something. Seven signals test for that: a decision only the owner can make, money moving, an unhappy customer, a hard deadline, a commitment already promised, anything legal or regulatory, and payment details that have changed.